**How to supervise Claude in Chrome during a task**

1. **Read about the risk first.** Anthropic warns that browser AI faces unique security risks such as prompt injection, where malicious actors hide instructions on a page to trick Claude into unintended actions like sharing bank information or deleting important files. Anthropic has shared its testing results, including possible attack scenarios, and strongly encourages reading about the risks before use. It describes its protections as tested against real attacks but not foolproof: attack vectors keep evolving, and Claude may hallucinate.

2. **Confirm which browser Claude will use in Claude Cowork.** Cowork includes a built-in browser with nothing to install, kept fully separate from your own browsing. People new to browser use get it by default, and existing Claude in Chrome users keep the extension as their default. Go to Settings → Cowork → Preferred browser to switch whenever you like.

3. **Pick an approval style.** For tighter control, use Permissions Mode and grant access site by site. Alternatively, let Claude proceed without step-by-step approval. A separate safety check then examines each action for risk and for hidden site instructions before Claude acts, and it tells you if something seems off.

4. **Read Claude's prompts carefully.** Claude asks before financial, personal or work-critical actions.

5. **Stop when something is unexpected.** Some sites hide instructions that override yours. Anthropic's classifiers provide a defense, but Anthropic advises pausing and reviewing if Claude behaves unexpectedly.

6. **Report problems through the feedback options.** Anthropic says these reports are how it catches attacks it hasn't seen.